The `unset` list in Anthropic's Python example for the Claude API bash tool removes Anthropic credentials from the environment of the shell that runs Claude's commands. It holds a `-u` flag for each of three variables and is expanded into the launch command:

```python
keys = ["ANTHROPIC_API_KEY", "ANTHROPIC_AUTH_TOKEN", "ANTHROPIC_IDENTITY_TOKEN"]
unset = [arg for key in keys for arg in ("-u", key)]
self.process = subprocess.Popen(
    ["/usr/bin/env", *unset, "/bin/bash"],
    stdin=subprocess.PIPE,
    stdout=subprocess.PIPE,
    stderr=subprocess.STDOUT,
    start_new_session=True,
    text=True,
)
```

Commands executed in that bash process do not inherit the API key or either token.